Dalia is building a chat helper for her bicycle repair shop's website. A customer describes a slipping chain, gets advice, then types "how much would that cost?" and the reply shows no idea what "that" means. Her code sends only the customer's latest line to Claude's API.

The cause is that the API is stateless: context from an earlier request does not carry over to the next. The Claude Cookbook guide "Retrieval augmented generation" (published July 2, 2024) recorded this point in an evaluation question about multi-turn conversations.

Dalia's application therefore has to hold the conversation itself. It keeps a conversation history array, appends each new message to that array, and sends the complete history with every request. When the cost question arrives, the request also contains the earlier exchange about the chain, so Claude has the context it needs.